An open-source maintainer changes the region setting at the top of the job that halts her coding agent. The job still fails in her own account, and she can't see why one edit wasn't enough.

The job is `stop-agent-on-close.yml`, a GitHub Actions workflow in Anthropic's archived riv2025-long-horizon-coding-agent-demo. LEARNINGS.md marks four hardcoded values in it as "[must fix]", each of which breaks the workflow for any new deployment:

1. The top-level `env.AWS_REGION`, set to `us-east-1`.
2. The `AGENT_ARN` string in the inline Python script, which contains both a literal account number and the region.
3. The fallback of `os.environ.get('AGENTCORE_AGENT_ID', ...)`, which is the original runtime ID, even though the variable is passed in as an env var.
4. The `region_name='us-east-1'` argument of the boto3 client.

Her edit covered only the first item. The boto3 client ignores `env.AWS_REGION` and uses its own hardcoded string.